**Config-surface levers versus prompt content**

Config-surface levers are one kind of change that a round of eval hill-climbing can make to a Claude-powered app. The category covers model parameters, tool configs, `effort` and anything else validated server-side at create or call time, which sets it apart from prompt content. A round that changes such a lever first runs a premise probe: one case, used to confirm that the setting is accepted. Where the response exposes the setting, the probe also confirms that it was echoed back.